Any repair changes a machine, possibly incorrectly, which makes recent service, adjustment or repair work a candidate cause of failures that start soon afterwards. Testing that link depends on timestamps that line up. For this reason the test goes ahead only if `time-alignment.md` verifies; a failed alignment means that it is not run, and the output must state that. Anthropic's Claude for Manufacturing plugin includes it in the root-cause-capa skill as the check for correlation with a maintenance event.